**After a 503 I'm chunking my plugin additions for a Claude Tag Bundle. Should each chunk contain only its own new plugins?**

No. Every request replaces the Bundle's plugin list, so it has to carry the current list plus a few more plugins. A chunk with only new entries would become the entire list.

Splitting is the right response when a Claude Tag API request that adds many plugins fails with `503`. First read the list again, because the failed change might have been stored. Suppose the Bundle holds 6 plugins and you want 9 more. Send those 6 plus 3 new ones, then the 9 plus 3, and finally the 12 plus 3. Keep retries limited, since some causes last. The API is in beta for Claude Enterprise organizations.